**Worked example: a PIA for a location sharing feature**

A privacy lawyer uses the privacy-legal plugin from Anthropic's claude-for-legal repository and asks its pia-generation skill for a Privacy Impact Assessment (PIA):

```
/privacy-legal:pia-generation "Location sharing feature"
```

**What kind of document comes back.** The result is the team's internal assessment. It is not a DPIA for a supervisory authority, which the skill does not write; it regards that as a more formal document carrying specific regulatory requirements.

**How a risk is handled.** The skill offers this as a well-written risk: "Location history accessible by support staff via the admin panel without audit logging — a malicious insider could track a user undetected". The matching condition for the product team reads "add audit logging to the admin panel's location lookup, owner: [eng lead], before launch." The skill's role is to describe what needs mitigating. It does not design the mitigation, so how the fix gets built is for engineering to work out.

**How the output closes.** The last thing Claude is instructed to produce is a next-steps decision tree, a set of options for what to do next, following `## Outputs` in the plugin's CLAUDE.md. Five branches exist by default: draft the X, escalate, get more facts, watch and wait, and something else. They are not binding. The skill tells Claude to treat them as a place to begin and to tailor the options to what was just produced, here the location sharing PIA.

**Who decides.** The tree itself is the output, and picking a branch is up to the lawyer.